Three credentials are passed when creating a Zoom API client in the TypeScript example given by the partner-built Zoom plugin for Claude, in its OpenAPI reference in anthropics/knowledge-work-plugins: an account ID, a client ID and a client secret. They are read from `ZOOM_ACCOUNT_ID`, `ZOOM_CLIENT_ID` and `ZOOM_CLIENT_SECRET` in the environment and handed to `new Zoom(...)`. The `Zoom` constructor comes from `@zoom/rivet`, the package for Zoom's official client library, Zoom Rivet.

```typescript
import Zoom from '@zoom/rivet';

const zoom = new Zoom({
  accountId: process.env.ZOOM_ACCOUNT_ID,
  clientId: process.env.ZOOM_CLIENT_ID,
  clientSecret: process.env.ZOOM_CLIENT_SECRET,
});
```